A toy maker's design team built an MCP server for its parts library that answers any caller on the office network without a sign-in. They'd like Claude in claude.ai to use it as is.

An MCP tunnel in Claude Enterprise is how such a server gets added as a connector: an Owner creates the tunnel in claude.ai, and an engineer deploys the tunnel stack, for example with Docker Compose on a Linux host. The server has to meet three conditions of its own:

- It uses the Streamable HTTP transport.
- It requires OAuth.
- It fits the limits for MCP servers.

The parts library fails the second condition, so the team changes it to require OAuth before setup. They also confirm the transport and compare the server with the limits. Every additional MCP server that they put behind the tunnel must meet the same three conditions.